# Work log: connecting an EFS bucket with Terraform

*An engineer's notes from setting up Amazon S3 customer-owned storage for Enterprise Frontier Safeguards (EFS, beta), using the **Connect storage** dialog in the Claude Console.*

**09:10.** The apply failed because another AWS account already has a bucket with the name I entered. Terraform created nothing, and repeating the apply can't fix this. Had the bucket been in our own account from an earlier apply, I would have kept the name and restored the folder's state or run `terraform import`.

**09:25.** I deleted the storage destination (the bucket's entry under **Storage destinations**) and connected a new one with another name. I'm applying with the commands that the dialog gives for this new destination. A CloudFormation user would also have deleted the failed stack.

**09:40.** This first apply failed partway. Here a repeat does work: the same apply created what was missing.

**09:55.** **Test setup** said that Anthropic couldn't run the test. I waited a few minutes and ran it again. If the message had kept showing, the next step was to tell our Anthropic account team.

**10:05.** The test ran and failed with "Anthropic could not assume the verify role". Our roles don't have fixed names like `anthropic-efs-ingest`, so I checked the inputs. Setup had completed, and the file came from the dialog. That matters because a copy from elsewhere can create roles under names the test can't find, which means a new destination, a new bucket name and the dialog's file.

**10:15.** The AWS account ID matches the account I deployed in, but the region that I entered doesn't match the deployed one. Changing either value takes deleting the storage destination and connecting a new one, so that comes next.